**Logged in with gcloud. Did it take?**

*Ran the login, browser said fine. Before blaming my Python code, how do I confirm that Claude Models on Google Cloud (Anthropic managed) has a credential to work with?*

Ask Application Default Credentials (ADC) for a token directly:

```bash
gcloud auth application-default print-access-token
```

This is the check that ADC is working. It matters because ADC is where the SDK client for Claude Models on Google Cloud (Anthropic managed) gets its Google access token when you pass no token provider or credentials object, and where the `ant` CLI always gets it. For local development, the login that sets up ADC is `gcloud auth application-default login`. Permissions are a separate matter: Google Cloud still checks IAM on each request and returns HTTP 403 if the needed permission is missing.